**Remote control for Ubuntu in WSL 2 with Claude Science**

Remote control connects a machine to Claude Science with one command, and it works for Ubuntu in Windows Subsystem for Linux (WSL 2) on your own PC. Copy the command from **Add compute** under **Remote compute** at claude.ai/science, then run it in the Ubuntu terminal. Code runs in a sandbox. The connection lasts while that terminal stays open, and after a restart you need to run the command again.